**Orphan or one-sided? Classes 1 and 6 compared**

The data-consolidate skill in Anthropic's Claude for Manufacturing plugin sorts unmatched rows from a join into eight classes. Two of them start from the same evidence: the key is well-formed, and no rung of the normalization ladder (the numbered steps that adjust keys to look for a match) finds a partner. They are nonetheless handled differently.

| | Class 1: orphan record | Class 6: genuine one-sided record |
|---|---|---|
| What it is | A record references a key that does not exist on the other side at all. | A record is simply absent from the other dataset. |
| Example | A production record reports output against `WO-88213`, and NetSuite has no such work order. | An ERP part was never produced, a CMMS machine is in no production record, or a supplier has no purchase orders in the window. |
| Extra test | None beyond the shared evidence. | The absence fits the record's own type and dates. |
| Meaning | Somebody ran an unauthorized job, the work order was deleted after the fact, or the exports are from different dates. | Usually nothing is wrong. |
| Fix | None automatic. | None. |

An orphan is handled as a question rather than a formatting problem. The three explanations for a missing work order are very different, so the skill lists the orphans with quantities and dates, says which explanation the surrounding evidence supports, and checks the date window before concluding anything.

For a one-sided record the instruction is "Report, do not alarm", unless another source contradicts the record. An item master legitimately holds parts that are not currently running.

The skill distinguishes the two because an orphan is a problem and a one-sided record generally is not; conflated, they make the entire report read as noise.